**`.agent_cache.json` in Agent Battle**

`.agent_cache.json` is a file in the Agent Battle workshop (anthropics/cwc-workshops) that can go stale and point at a dead agent. The `cwc-fix` command lists two symptoms of this in the participant's script `my_agent.py`: it says "no tools", or it hangs forever at "looking for existing agent". The fix is to delete the file and retry.

```bash
rm -f .agent_cache.json
```